**Q: My plan for an `anthropic_federation_rule` is to set only `audience` inside `match`. That counts as a condition, so it should be enough, right?**

It isn't. In the Anthropic Terraform provider (public beta), `match` holds the conditions the verified JWT must satisfy for the rule to apply, and `audience` alone is not sufficient. You need at least one of `subject_prefix`, `claims` or `condition`.

Two other shortcuts don't count either. A wildcard-only `subject_prefix` such as `*` does not meet the requirement, and neither does an `iss` entry in `claims` that equals the issuer's own `issuer_url`. Exact-match claims like these do qualify:

```terraform
match = {
  claims = {
    event_name = "push"
    ref        = "refs/heads/main"
  }
}
```